Several computer use actions can arrive in one turn from Claude Opus 5.6, so an agent loop that handles a single `tool_use` block per turn can miss some. Code that looked in `input.action` to learn what to do must switch to the block's `name` (`Name` in C# and Go). When returning a result, it copies the matching block's `toolset_name` (`toolsetName` in Java and PHP, `ToolsetName` in C# and Go). These rules come with the toolset `computer_toolset_20260801`.